**`<Plugin or Dependency> "<name>" has conflicting version requirements`**

This Claude Code plugin error means no version of the named plugin or dependency satisfies every range that pins it. The message lists those ranges, so you can see where they clash. To resolve it, uninstall or update one of the conflicting plugins, or ask the upstream author to widen its version constraint.